With Claude Opus 4.8, thinking is adaptive: the model decides how much to think, steered by the effort parameter. On the Claude API that parameter defaults to `high` for this model. The reliable knowledge cutoff of Claude Opus 4.8, the date through which its knowledge is most extensive and reliable, is January 2026. Its training data cutoff is January 2026 as well.